The paid-in-the-last-14-days check is part of invoice-chase, a skill in Anthropic's Small Business plugin. It runs across every connected processor and tells Claude to check PayPal, Stripe, Square and Shopify settlements before drafting anything. If a recent payment shows up, the flag "possibly paid — verify" replaces the draft. The skill calls reminding a customer who has just paid through another channel its single most damaging failure: it is embarrassing, looks careless and lands on customers who pay reliably.